**Claude Code shows "PreToolUse:Bash hook failed" with my error text underneath. That means it was blocked, right?**

It means the opposite. A `PreToolUse:<tool> hook failed` notice with your hook's stderr below it tells you that the hook did not stop the tool call. For example, a `PreToolUse` hook on the Bash tool that prints `something broke` to stderr and exits with code 1 produces the `PreToolUse:Bash hook failed` notice with this line under it:

```text
something broke
```

The command still proceeds. To block it, the hook should exit with code 2. If the stderr message in the notice is cut off, enable debug logging and run the hook again to read the remainder.